Gateway model discovery is a Claude Code feature that queries an LLM gateway's `/v1/models` endpoint at startup and adds the returned models to the `/model` picker. It works only with gateways that expose the Anthropic Messages format. Claude Code doesn't run it if any `CLAUDE_CODE_USE_*` provider variable is set, and that holds even when `ANTHROPIC_BASE_URL` is set alongside it. It also stays idle when `ANTHROPIC_BASE_URL` is unset or points at `api.anthropic.com`. Discovery is off by default and is enabled with `CLAUDE_CODE_ENABLE_GATEWAY_MODEL_DISCOVERY=1`.